**Why an agent's input stays large after one big lookup**

When a Claude API agent's token count jumps on one turn and never comes back down, the likely cause is a large payload that a tool returned earlier. Nothing removes it once its useful information has been extracted, so each subsequent request carries it again. This is the behavior of an unmanaged agent loop: bulky tool results accumulate in the context window until the application steps in, for example with context editing, a beta feature that prunes stale content.